Anthropic's Code Modernization Playbook treats availability as a part of risk reduction. It says high-availability architectures eliminate the single points of failure that plague legacy systems. A single point of failure is one component whose breakdown takes the wider system down with it, and the playbook states that in legacy systems such a failure could bring down entire business operations for hours or days.